**After a few rounds of tuning, my Agent Skill's description is a lot longer than when I started. Is there a cap I should worry about?**

There is. The Agent Skills specification enforces a hard limit of 1024 characters on the `description` field in `SKILL.md` frontmatter. The growth you noticed is common: descriptions tend to get longer during optimization.

Make the length check part of each revision rather than something you do once. Every time you rewrite the description in the optimization loop, confirm that it is still under 1024 characters. A version that fit comfortably in the first round may not fit after several rounds of broadening its scope and adding specifics about what the skill does not do.